`a name bound to a function expression, outside the hook's own file` is the message Tomás gets after splitting his note-taking Claude Code mod into several JavaScript files. A mod is a plugin whose hooks run when Claude Code events happen. He had put a helper in a second file as an exported arrow function and passed it `$`, the mods API.

A hook can pass `$` to a function imported from another of the mod's files only when that file declares it with the `function` keyword. An imported arrow function fails validation with the message above. Tomás rewrites the export:

```javascript
export function loadNotes($) {
  return $.store.get('notes')
}
```

Passing `$` to an imported function this way requires Claude Code v2.1.299 or later, which he checks with `claude --version` in his shell. He then reruns `claude plugin validate` on the mod's directory.